Finish first, archive second: that is the treatment for one category of session when self-hosted Claude Managed Agents goes from 0.20.0 back to an earlier release by redeploying. Both actions happen before 0.20.0 is stopped. The reason is that turns in these sessions may fail on the release being returned to. The category covers every session that uses async tools.